The copy-editing prompt of Anthropic's Clinical Trial Forecast skill, `copyedit_section.md`, explains how Claude should cut a report part whose input exceeds the word ceiling for that part. Subsections about parameters that move the estimate by less than about 2 percentage points are merged into one short subsection. Restatements and background are dropped, and tables are shortened to their load-bearing rows. Four things may never be dropped: a headline number, a citation that anchors one, a figure, or a table that grounds a load-bearing step.